Reversing just one of Claude's spreadsheet changes has a short window. A card listing what Claude updated appears when it finishes, and it disappears once you work in the cells or a few seconds after you return to the sheet. If that card offers "Undo," only Claude's change is taken back. Once it is gone, the route is Version history, where restoring an older version discards later edits too. This is how Claude Sheets works, Claude's built-in spreadsheet in beta on Pro, Max, Ultra, Team, and Enterprise plans.